Regulatory compliance, security and scalability were requirements for a fully licensed European bank adopting an AI model, and availability through AWS Bedrock in Europe met them. The bank also wanted strong reasoning and multimodal capabilities for complex financial decisions. According to Anthropic's customer story, these were the grounds on which the digital bank N26 selected Claude.